The `zoom_events_basic` scopes are four Zoom Events classic OAuth permissions listed in the partner-built Zoom plugin in `anthropics/knowledge-work-plugins`. `zoom_events_basic:read` ("View your Zoom events") and `zoom_events_basic:read:admin` ("View all events information") both cover List events and Get an event. `zoom_events_basic:write` and `zoom_events_basic:write:admin` both cover Create an event, Update an event, Delete an event and Event actions.